**Comparison: three kinds of incident write-up in claude-tag-oncall**

The claude-tag-oncall plugin for @Claude in Slack, published in Anthropic's claude-tag-plugins repository, produces different documents at different stages of an incident. Three of them are compared here. A sitrep is a status report on an incident that is still under way.

| | Interim update | Sitrep | Postmortem |
|---|---|---|---|
| Skill | `incident-investigate` | `incident-sitrep` | `incident-postmortem` |
| When | During an investigation | While the incident is live, on ask or on a schedule | After mitigation |
| Length | At most two short sentences plus leads | One screen, numbered | One screen |
| Chart | A chart or flow chart image in its own message, when it explains or evidences the cause | One chart | One before/during/after chart |

The interim update opens with a bold `**TL;DR:**` header and names the one or two leads that Claude is working, never more than three.

To build a sitrep, Claude finds the previous one, reads the incident channel and the findings since then, and re-reads the key signal. The post contains a status line, a two-sentence TL;DR, impact with peak and now, since last sitrep, in progress with owners, needs, next update, the chart and links. Its facts come only from people in the channel or from Claude's own fresh read, and it never includes Claude's own guess at cause or recovery time.

The postmortem draws on the incident channel, the alert thread and live data, and is zero-context: written for someone who has never seen the incident. It covers what happened, impact with numbers, detection, timeline with durations, why, fix, and follow-ups with owners. A person edits and publishes it. If the oncall memory, the plugin's shared team notes, holds a team template, the postmortem follows it.